**Claude Fable 5.2 thinking blocks sent to another model**

Thinking blocks produced by Claude Fable 5.2 are unreadable to Claude Fable 5.1. A router switch, a client-side retry or a classifier refusal fallback can move a conversation from Claude Fable 5.2 to a different model, Claude Fable 5.1 among them. The API then drops whichever blocks the receiving model can't read. No error results, and the dropped input tokens aren't billed. The receiving model proceeds without that reasoning, so cost and latency can rise on the first turn following the switch.